**Avoiding a 400 error or a cache miss with an all-deferred toolset**

Two problems share one cause on the Claude Messages API. One is a 400 error when all tools are withheld at the start. The other appears when that error is waived, which requires both the `inline-tools-2026-09-15` beta header and a `tool_addition` block in `messages`: the first by-value tool definition then triggers one full cache miss. The fix for both is to keep one entry in `tools` that is offered from the start, meaning it lacks `defer_loading: true`. A tool search tool qualifies as that non-deferred entry.